"Realistic distribution" is a task design check in Claude Platform's eval health checklist, a set of requirements for building or auditing an evaluation suite (an eval). It asks whether the eval's cases resemble what the application receives in production. The method is simple: take a handful of cases and compare them with production traffic. When an obvious divergence appears, state it up front, so that anyone reading the scores can calibrate how far the results transfer to real use.